HIPAA eligibility does not extend to Claude Managed Agents self-hosted sandboxes: their status is "Not eligible." Self-hosted sandboxes are the beta feature that runs an agent's tool calls on infrastructure you control while Anthropic runs the agent. The ineligibility isn't specific to them, as it applies to all sub-features of Managed Agents.